**`user` turns that can't carry text yet**

A `user` message on the Claude Messages API is limited to `tool_result` blocks whenever a server tool call, an MCP connector call, or a run of Claude's code (programmatic tool calling) is still unfinished. Applications that use async tools, where a slow custom tool call is answered as running and completed later, have to account for this because users often write while work is under way. Such text stays with the application. It can be sent once a response arrives in which no call or code run of those three kinds is left unfinished.